Jamal, a customer success manager, has written a help page whose second section runs to nine sentences in one block and covers both inviting teammates and changing their roles. It feels heavy, and he isn't sure where to cut.

Two formatting rules from the `/kb-article` skill in Anthropic's customer-support plugin give him the answer. The first keeps paragraphs short, at "2-4 sentences max." The second is one idea per section, and the skill spells out the remedy: if a section covers two topics, split it. Both fit the skill's instruction that a knowledge base draft stay scannable through headers, numbered steps, and short paragraphs. Jamal would therefore make one section for invitations and another for roles, then break any remaining paragraph longer than four sentences. The same rules guide Claude when it drafts an article through `/kb-article`.